An online furniture store has a Python backend that creates `Anthropic()` clients in a dozen modules, for product blurbs, search help and order summaries. The team wants each Claude call to appear in its monitoring, and an engineer has budgeted a day to edit every constructor.

Those edits aren't needed. In the Anthropic Python SDK, a plain `Anthropic()` client emits OpenTelemetry spans (records of traced operations) for calls such as `client.messages.create(...)` once a tracer provider has been registered with `trace.set_tracer_provider(provider)`. No `open_telemetry` option has to be passed. The condition is timing: the registration must happen before the first call that should be traced.

```python
from anthropic import Anthropic
from opentelemetry import trace
from opentelemetry.sdk.trace import TracerProvider
from opentelemetry.sdk.trace.export import ConsoleSpanExporter, SimpleSpanProcessor

provider = TracerProvider()
provider.add_span_processor(SimpleSpanProcessor(ConsoleSpanExporter()))
trace.set_tracer_provider(provider)

client = Anthropic()  # no open_telemetry argument
message = client.messages.create(
    model="claude-opus-5-6",
    max_tokens=1024,
    messages=[{"role": "user", "content": "Describe an oak bookshelf"}],
)
```